Fatima runs a multi-turn research assistant built on Claude Sonnet 5.5 and the Claude API. Once in a while a reply includes a chunk of encrypted gibberish, so she wrote a cleanup step that deletes anything unreadable from the conversation history before the next request.

That cleanup throws away something Claude can use. The chunk is a `redacted_thinking` block from extended thinking, Claude's step-by-step reasoning before an answer. Such a block appears when safety systems flag the reasoning, and some or all of it is then encrypted into the block's `data` field. Fatima cannot read it, but the Claude API decrypts `redacted_thinking` blocks when they are passed back, which lets Claude continue its response without losing context.

She changes the cleanup so that it only affects what appears on screen. Blocks whose `type` is `"redacted_thinking"` stay in the stored history and go back to the API with the next request.